A developer is partway through a delicate database migration and doesn't want messages from other sessions flowing into this project's Claude Code session. Her user settings and her company's managed settings both let such messages through.

The `crossSessionInbound` key handles it, set in the project local file `.claude/settings.local.json`, which affects only her in this one project:

```json
{ "crossSessionInbound": "refuse" }
```

The other restrictive value is `hold`. Claude Code honors either one from that file over a more permissive value, whether it comes from managed settings, the `--settings` flag or `~/.claude/settings.json`. That is an exception to normal precedence, where managed settings and the command line outrank the local file.

If she creates the file by hand, she should add it to `.gitignore` herself.